The clinical-trial-protocol skill in anthropics/healthcare shows the format of its intervention-specific toxicity table with one example row, Grade 2 pneumonitis. The action is to hold the intervention, and management is prednisone 1 mg/kg/day tapered over 4-6 weeks. The study drug resumes at a reduced dose level only after two conditions are met: resolution to Grade ≤1 and completion of the steroid taper. Grade 3-4 pneumonitis, or a recurrence at Grade 2, leads to discontinuation. The skill's README states that generated protocols are preliminary and not medical advice.